# Worked example: a long-lived tenant requests a no-expiry MCP webhook

A platform tenant holds many webhook subscriptions on an MCP server that follows SEP-3415, the MCP Events Extension proposal (created 2026-10-05, status Final). The `ttlMs` field of `events/subscribe` carries the suggested lifetime in milliseconds. A brief session would suggest minutes, and a tenant like this one can suggest days or more. Omitting the field would select the server default, so the tenant sends an explicit `"ttlMs": null` to ask for no expiry. The server agrees:

```jsonc
{
  "resultType": "complete",
  "id": "sub_a3f1c8e2b0d49f7e",
  "refreshBefore": null,
  "cursor": "cursor_start_001",
  "truncated": false
}
```

This reply is legal only because the request carried `ttlMs: null`. An unwilling server would have returned a finite timestamp. The subscription now lasts until `events/unsubscribe` or server-initiated termination.

**The server restarts.** The subscription MUST survive, because the tenant is not expected to refresh or unsubscribe and would never detect a silent drop.

**The endpoint fails for a long time.** With no expiry to collect dead endpoints, the server MAY drop the subscription after sustained delivery failure over a server-defined window. It SHOULD attempt a `terminated` envelope at that point.

**Quiet weeks pass.** The tenant SHOULD still call `events/subscribe` now and then. That call advances the cursor (the resume position), reports problems in `deliveryStatus` and reactivates suspended delivery. An occasional `events/list` limits how long a change to an event descriptor goes unnoticed. Correctness no longer depends on either call.

**Plans change.** Each refresh grants the TTL afresh under the original rules. Sending `"ttlMs": 3600000` converts the subscription back to a finite one, and later refreshes can lengthen or shorten the cadence with other values.